Being in control does not stop a process from making scrap, and staying within spec does not mean that it is in control. The two conditions are judged against different limits, control limits for one and specification limits for the other. Claude is accordingly instructed to give results against each kind and mark clearly which limit is which. The instruction comes from the root-cause-capa skill in Anthropic's Claude for Manufacturing plugin, which rates mixing them up as the error made most often in this area.